Two wishes collide in a shift-scheduling tool for cafés. The developer wants Claude to weigh staff availability before writing a roster, and also wants the roster-saving call to have well-formed input every time. Forcing the call looked like the way to get the second.

In the Claude API these are separate problems. Setting `tool_choice` to `any` or `tool` forces a call but prevents thinking ahead of it: with adaptive thinking the response has no thinking block, extended thinking (deprecated) returns a 400 error, and models that don't support forced tool use reject it on every request.

To leave room for reasoning, set `tool_choice` to `auto` and say in the prompt when to call the tool, for example, "Once you have checked everyone's availability, call the roster tool." To guarantee the shape of the tool's input or of the answer, use strict tool use or structured outputs.